**`classifier_verdict` for Code Mode calls in auto mode**

`classifier_verdict` is absent from the OpenTelemetry events of a tool call that the auto mode classifier's review of the code covers. This applies to Code Mode, Claude Code's experimental feature in which Claude writes JavaScript to make tool calls, and where the classifier reviews the code and not each call. The verdict is on the `tool_decision` events of the `REPL` tool, which runs the code; pick those with the same `request_id` as the call. If more than one event matches, the events don't show which piece of code made the call. OpenTelemetry events with Code Mode need v2.1.329 or later.